**Same tools and same cloud provider after dispatch**

When a command-line tool resolves in your terminal, it also resolves for work you send off from that terminal, and a cloud provider chosen there stays chosen. Claude Code carries over the dispatching shell's `PATH`, its provider selection (for example `CLAUDE_CODE_USE_VERTEX` or `CLAUDE_CODE_USE_BEDROCK`), its `ANTHROPIC_DEFAULT_*_MODEL` aliases, and an exported `CLAUDE_CODE_EXTRA_BODY` override. The session that inherits these values is a background session, a conversation that runs detached from any terminal and shows up in the research-preview agent view opened with `claude agents`.